Kwame runs the software for a bike rental shop. When a customer asks the shop's Claude-based assistant what is available, his code pastes the whole inventory into the prompt. He would prefer that Claude call his own lookup function when it needs the answer.

That subject is tool use, and the Claude Academy course "Building with the Claude API" has a module on it, "Tool use with Claude". After Introducing tool use and Project overview, the lessons cover Tool functions, Tool schemas, Handling message blocks and Sending tool results. They continue with Multi-turn conversations with tools, Implementing multiple turns, Using multiple tools and Fine grained tool calling. The last two lessons are The text edit tool and The web search tool. Kwame can work through them in order at academy.claude.com and finish with the "Quiz on tool use with Claude".